**Q: I fetched a Claude Tag Bundle by its ID and can't see which repos or credentials it gives Claude. Where is that information?**

Get Bundle, in the Claude Tag beta organization API, returns the Bundle itself but not what it grants. A Bundle is attached to Slack channels or workspaces, and each kind of grant it holds has its own read endpoint:

```
GET /v1/organizations/claude_tag/bundles/{bundle_id}
GET /v1/organizations/claude_tag/bundles/{bundle_id}/plugins
GET /v1/organizations/claude_tag/bundles/{bundle_id}/repositories
GET /v1/organizations/claude_tag/bundles/{bundle_id}/credentials
GET /v1/organizations/claude_tag/bundles/{bundle_id}/domains
```

The first line is Get Bundle. The other four are Get Bundle Plugins, Get Bundle Repositories, List Bundle Credentials and List Bundle Domains. They return the Bundle's Plugins, repositories, credentials and domains. The credentials come back without any secret.